**Q: Saw code that just does `await runner` on a tool runner. Typo? I only need the last answer, no loop.**

It's valid code. The `BetaToolRunner` in the Anthropic TypeScript SDK, which the beta `anthropic.beta.messages.toolRunner()` returns, is directly awaitable, and awaiting it is equivalent to calling `runUntilDone()`. Either of these lines does the job:

```ts
const finalMessage = await runner.runUntilDone();
```

```ts
const finalMessage = await runner;
```

`runUntilDone()` waits for the conversation and returns the final assistant message. It differs from the similarly named `done()` in that it eagerly reads the stream, while `done()` is used after you consume the iterator with `for await`. For the last answer with no loop, pick `runUntilDone()` or `await runner`.